Telling Anthropic's expected access-denied errors apart from other events in AWS CloudTrail takes three matching values at once. The errors come from checks on a customer-managed encryption key (CMEK) on Claude Platform and Claude Enterprise. Filter an event out when its resource is `arn:aws:kms:<REGION>:<AWS_ACCOUNT_ID>:key/<KEY_ID>` in `resources.ARN`, its account is `915198916910` in `userIdentity.accountId`, and it carries `Y21lay12YWxpZGF0aW9u` in `requestParameters.encryptionContext.associatedData`. Since any caller is able to set that last value, it can't serve as the whole filter.